A biostatistician fears two kinds of bad number in data drawn from notes: a mistyped result far outside anything plausible, and a result recorded in a unit other than the one his analysis expects.

Both are caught by the `range` check in clinical-note-extract, a skill in Anthropic's anthropics/healthcare repository. The check takes `min`, `max` and an optional `unit`. During the validation pass after extraction, it flags a `value` outside `[min, max]` and flags a unit mismatch.

```json
"check": {"kind": "range", "min": 5, "max": 150, "unit": "%"}
```

With this check, a value below 5 or above 150 is flagged, as is a unit other than `%`. The worker that reads the note captures a number's unit as written. For that reason, the statistician must put the expected unit in `check.unit` if he wants mismatches flagged.